`claude_code.safety_event` is an OpenTelemetry event that Claude Code stopped sending in version 2.1.312. The same release changed what OpenTelemetry's `mcp_server.name` reports. For fixed-URL remote MCP servers declared by plugins from the official Anthropic marketplace, `mcp_server.name` now carries the server's real name, where it previously carried the value `custom`.